# Decision guide: which MCP Inspector branch concerns your work?

The `modelcontextprotocol/inspector` repository holds the Model Context Protocol (MCP) Inspector. The Inspector V2 Working Group's charter names three branches in its end-of-Q2 targets: `main`, `v1.x` and `v2/main`. These are planned milestones, so check the repository's actual state before acting on them.

**You work on the shared layer or the browser UI.** Follow `v2/main`. Inspector Core, the shared-code architecture that supplies common MCP and protocol interfaces to all Inspector front-ends, is due to be merged there by the end of Q2. The criterion has a second half: Core must also work end-to-end with the Web UI, the browser-based inspector built on Mantine and TypeScript.

**You work on the command-line or terminal tools.** Follow `v2/main` as well. The CLI Inspector is the command-line interface and the TUI Inspector is the terminal UI, and both share Inspector Core. The charter expects the two of them to land on `v2/main` by the end of Q2 and to run end-to-end against Core.

**You depend on the existing Inspector.** Watch `v1.x`. The Inspector that lives on `main` is scheduled to move to the `v1.x` maintenance branch by the end of Q2, and to be officially deprecated by that same deadline.

| Your interest | Branch | End-of-Q2 target |
| - | - | - |
| Inspector Core with the Web UI | `v2/main` | Merged and working end-to-end |
| CLI and TUI Inspectors | `v2/main` | Merged and working end-to-end with Core |
| Existing Inspector | `main` to `v1.x` | Moved and officially deprecated |